A run can leave behind several artifacts, and only one of them earns space in the body of a results page written beyond `report.html` for a Claude app's eval hillclimb (rounds of changes scored by an eval). For a training case, the output that decided the grade can be shown directly. For a case in the held-out test split, a file link takes its place. The test for inlining is therefore whether it is the artifact the grade depends on and whether it lies outside the test split.